# Design note: seeing what Claude Code agents are doing

**Goal.** A team running Claude Code subagents and background sessions wants to know who made each request, which sessions are waiting, and when to look at the screen. Four changes from May 2026 cover those needs.

**Attribution.** Claude Code 2.1.139 (May 11, 2026) made API requests from subagents carry two headers, `x-claude-code-agent-id` and `x-claude-code-parent-agent-id`. In the same release, `claude_code.llm_request` OTEL (OpenTelemetry) spans gained the attributes `agent_id` and `parent_agent_id`. The headers serve anything that sees the API request, and the attributes serve anything that reads the spans.

**Naming.** The Agent tool selects a subagent through its `subagent_type` value. Version 2.1.140 (May 12, 2026) made that matching case- and separator-insensitive, so `"Code Reviewer"` resolved to `code-reviewer`.

**Overview.** For a person rather than a telemetry pipeline, 2.1.139 added agent view as a Research Preview. Running `claude agents` showed one list of every Claude Code session, covering those running, those blocked on you, and those done.

**Alerts.** A list helps only while someone is looking at it. Version 2.1.141 (May 13, 2026) gave hook JSON output a `terminalSequence` field, through which a hook could emit a desktop notification, a window title, or a bell without a controlling terminal.

**Version floor.** Using all four requires 2.1.141 or later, since `terminalSequence` was the last of them to arrive.